**What does the response body look like when I fetch a service account's workspace membership? I'm writing the parsing code.**

The Claude API's Get Service Account Workspace Member endpoint (`GET /v1/organizations/workspaces/{workspace_id}/service_accounts/{service_account_id}`, beta organization API) returns a `BetaServiceAccountWorkspaceMember` object. An example 200 response:

```json
{
  "created_by_actor_id": "created_by_actor_id",
  "implicit": true,
  "service_account_id": "service_account_id",
  "type": "service_account_workspace_member",
  "workspace_id": "workspace_id",
  "workspace_role": "workspace_admin"
}
```

Here `workspace_role` is the service account's role in that workspace, and `implicit: true` marks the default-workspace membership that is returned when no explicit membership exists. The ID values above are placeholders. Your code should also handle 400 for an archived workspace and 404 for an archived service account. The request needs an `org:admin` OAuth access token rather than an Admin API key.